**Why does my key's audit log have fewer entries than my API request count?**

*We attached our own encryption key to an Enterprise Frontier Safeguards workspace on Claude Platform. I figured each Claude API request would produce one key call in the log, but the totals don't match. Is something broken?*

A mismatch alone is expected. With Enterprise Frontier Safeguards (EFS, in beta), a customer-managed key's audit log shows calls from Anthropic once the key takes effect, but it does not show one for each request. A customer-managed key is one that you create in your own key management service and register with Anthropic.

Timing matters too. On a workspace that already serves traffic, the key can take up to a day to take effect after you save.